**A `[Pasted text #N]` placeholder whose cache file is gone**

A `[Pasted text #N]` placeholder in a recalled Claude Code prompt can outlive its cached content. On submit, Claude Code doesn't send the literal placeholder string, and it shows a notification naming the missing paste. In a plain prompt with text remaining, it removes the placeholder and sends the rest. In a shell mode command or a `/` command, where removal would change what runs, or in any prompt that removal leaves empty, it cancels the submission and keeps the original text, placeholder included. Delete the placeholder or edit the command, then resubmit.